**Next sprint we're putting a model gateway in front of our self-hosted Claude Managed Agents server. What should I retest?**

Retest two features. The first is images and documents sent by link. A `url` source in a user message loads only if your server calls the Claude API with no model gateway. Once the gateway is in place, the model receives the URL itself and never the image or document behind it. Switch those messages to a `base64` source, or to a `text` source for a document.

The second is async tools: with a model gateway, create your sessions without them. The same advice on async tools applies to a server that uses Amazon Bedrock in AWS GovCloud.